**Q: Updates are held and a new Claude Desktop release is out. In what order do I roll it out without locking people out of their SSH hosts?**

With `disableAutoUpdates` set to `true` and programs preinstalled on the SSH hosts, work from hosts to pilots to everyone else:

1. Install and check the release's two programs, the remote server and Claude Code, on every host, beside the old versions.
2. Update one pilot device for each operating system, and have each pilot user start a session on each kind of host.
3. Update the other devices.

Hosts come first because a device that updates before a host has accepted programs can't connect to that host or reach work already running on it.